A design choice in an eval that looks like a mistake to an outside reviewer is, almost always, something its author has context to justify. For that reason, Claude should present the results of an eval audit to the user as things it observed and changes it suggests. This guidance on reporting comes from `audit.md`, the Phase 1 reference file of the eval-audit-and-sweep skill in the `anthropics/cwc-workshops` GitHub repository.